**How to let Anthropic's MCP connectors reach your MCP server through a firewall**

When Anthropic sends a tool call to your MCP server, the request originates from one of Anthropic's outbound IP addresses, meaning the addresses Anthropic connects from. These steps cover the network side.

1. **Check whether any change is needed.** An allow rule matters only when your firewall or an IP allowlist restricts connections from Anthropic services such as MCP connectors. If nothing filters those connections, leave your configuration alone.

2. **Add the outbound IPv4 ranges as permitted sources.** From your network's perspective these are rules for incoming traffic:

```text
160.79.104.0/21
153.61.208.0/20
```

3. **Keep another access control in place.** Every Anthropic customer's traffic leaves from these same ranges. A source address in the list tells you that the request passed through Anthropic, and says nothing about which customer is behind it. The allowlist therefore shouldn't be the server's only gate.

4. **Leave TLS fingerprints out of the rule.** Matching on a fingerprint such as JA3 or JA4 is unreliable here, since a software update at Anthropic can alter the fingerprint at any time.

5. **Clear out retired entries.** An older allowlist may still hold outbound addresses that Anthropic has phased out and no longer uses. Delete any of these that you find:

```text
34.162.46.92/32
34.162.102.82/32
34.162.136.91/32
34.162.142.92/32
34.162.183.95/32
```